A publishing group has two halves. The editorial staff work in a Claude Enterprise organization, while the team building a manuscript-search tool uses a Claude Console organization. The developer asked to report on both expects to write two separate connectors.

One connector is enough. The Usage and Cost Analytics API (beta) serves both organization types through the same endpoints, parameters and response fields. It has two endpoints, and the choice between them depends on the question:

- `GET /v1/organizations/analytics/usage` reports token counts and request counts.
- `GET /v1/organizations/analytics/cost` reports cost in USD.

"How many requests did the search tool make?" goes to the usage endpoint, and "how many dollars did editorial spend?" goes to the cost endpoint. The credential does depend on the organization type, and some dimensions, such as `api_key_id`, apply only to Claude Console organizations.